**What tooling checks notebooks in the Claude Cookbooks?**

The repository's CONTRIBUTING.md calls it the notebook validation stack, and it has three parts. nbconvert executes notebooks so they can be tested. ruff is a fast Python linter and formatter with native Jupyter support, which lets it work on notebook code. The third piece, Claude AI Review, is code review carried out by Claude. Put together, anthropics/claude-cookbooks uses one tool to run notebooks (nbconvert), one to lint and format them (ruff), and Claude to review the code.